A contractor building an internal dashboard for an architecture firm has been handed an API key and asked to chart how busy each Claude chat project is. She knows the address to call but is unsure where the key belongs in the request.

For Get Chat Project Usage, the Claude API's beta endpoint at `GET /v1/organizations/analytics/apps/chat/projects`, the example request sends the key as a bearer token. That means the `Authorization` header holds the word `Bearer`, a space and then the key:

```bash
curl https://api.anthropic.com/v1/organizations/analytics/apps/chat/projects \
    -H 'anthropic-version: 2026-10-21' \
    -H "Authorization: Bearer $ANTHROPIC_API_KEY"
```

Here the shell fills in the key from the `ANTHROPIC_API_KEY` environment variable. She should also check with the firm's administrator that the key has the `read:analytics` scope, which this endpoint requires, and that the firm is on a Claude Enterprise plan.